**Why is my stuck session missing from the sandbox container list? I'm on the self-hosted Claude Managed Agents Compose stack and `docker ps` shows 10 others.**

Its absence is expected. All 10 workers, which each run one session's sandbox container, are taken, so the waiting session hasn't been given a container yet. That also means it won't turn up among the sessions you consider archiving. In the terminal that you keep for `docker compose`, print the session ID behind every container:

```bash
docker ps --filter label=cma-server.sandbox --format '{{.Label "cma-server.session"}}'
```

Then, in the terminal where the `ant` CLI points at your server, archive each listed session that you no longer use:

```bash
ant beta:sessions archive --session-id <session-id>
```

The waiting tool call finishes once a worker takes its session.